**Agent IDs of public channels shared in Enterprise Grid**

The agent ID of a public Slack channel, which is Claude Tag's identity for Claude in that channel, stops being exclusive to it once the channel is shared inside your Enterprise Grid. Other sessions can then use the same ID, for example sessions in other public channels shared the same way. An AWS trust rule pinned to that agent's subject accepts tokens from all of those sessions, and not from the one channel alone.